**Limiting how deep a page read goes**

Fifteen levels is the default maximum depth when the browser toolset in the Claude Platform's beta Messages API reads a page's accessibility tree. A different limit can be requested as a number, and the smallest value allowed is 1. Setting a lower number is one of the ways to bring an oversized read under the 50,000-character output cap. The optional parameter that holds this limit is `depth`, on the `read_page` tool.

```json
{ "depth": 1 }
```